An organization's zero data retention arrangement for Claude Code, abbreviated ZDR, does not extend to desktop apps installed from Claude artifacts. Members of such an organization can still install these apps in Claude Desktop during the beta, provided that an owner has enabled both required settings. One setting is Artifacts, and the other carries the feature's own name, Install as app.